**The default for a borderline offering**

Some products built on Claude restrict customers in ways that may or may not count as reliable limits. Ahead of launch, take such a case to the Anthropic account team with an account of the inputs customers can provide, the results shown to them, and the means of enforcing the restriction. While the reply is pending, the working classification on Claude Platform is promptable, the class for offerings with open-ended instructions and output.